**Our notes say Managed Agents spills tool output to disk at 100,000 tokens, and only for MCP servers. Is that right? A `bash` command just got truncated well below that.**

Both parts of that note need correcting. The threshold in Claude Managed Agents is 100,000 *characters*, which comes to roughly 25,000 tokens, so it triggers much earlier than a 100,000-token limit would. It also covers built-in agent tools such as `bash` and `grep`, in addition to tools exposed by MCP (Model Context Protocol) servers. A `bash` result longer than 100,000 characters is written to a file in the sandbox, and the agent gets a truncated preview plus the file path. The complete output is still available through the `read` tool.